**Timeline: the Code w/ Claude 2026 workshops around "Ship your first Managed Agent"**

The Code w/ Claude 2026 schedule listed a series of workshops led by Anthropic staff, alongside talks on a Founder stage and a Builder stage. The morning ran as follows for someone attending the workshops.

**08:30 – 09:30.** Check-in and breakfast.

**09:30 – 09:45.** Boris Cherny of Anthropic was listed for the Community general session on the Founder stage.

**10:00 – 10:45.** Jason Schwartz of Anthropic had the workshop "How we Claude Code."

**11:00 – 11:45.** Anthropic's Koki Yoshida led "Ship your first Managed Agent." Its description read: "Build and ship a working incident-investigator agent on Anthropic's Managed Agents platform: define an Agent, Environment, and Session, stream events, and wire up custom tools, all in six functions." The exercise was therefore a single agent for investigating incidents, with its three definitions, its event streaming and its custom tools fitted into six functions. According to the same description, participants would walk out with that agent running, with the mental model for the server-side loop, and with a roadmap to Managed Agents production features like subagents, vaults, and memory.

**11:45 – 13:30.** Lunch was scheduled to open as Yoshida's workshop ended.

**12:00 – 12:45.** Sam Jiang of Anthropic was scheduled for the workshop "Agents that remember," which started fifteen minutes after "Ship your first Managed Agent" finished and overlapped with lunch.